# Code review: one organization-scoped key for a whole Terraform configuration

**Change under review.** A configuration for the Anthropic Terraform provider on the Claude API. `ANTHROPIC_API_KEY` holds a service account key that is scoped to the organization, not to one workspace. One block manages agents, a workspace, workspace members, an OpenTelemetry destination and a federation rule.

```hcl
provider "anthropic" {
  organization_id = "00000000-0000-0000-0000-000000000000"
}
```

**Comment 1: agents.** A personal or service account key scoped to the organization can't manage Claude Managed Agents resources through the provider as this block stands. Setting `workspace_id` lifts that limit, and the key then acts in the named workspace:

```hcl
provider "anthropic" {
  organization_id = "00000000-0000-0000-0000-000000000000"
  workspace_id    = "wrkspc_00000000000000000000000"
}
```

**Comment 2: the federation rule.** This kind of key can't manage federation resources, service accounts or workspace service accounts. Move the rule elsewhere.

**Comment 3: the workspace.** The key can manage workspaces only if its service account has the admin organization role. Please confirm that it does.

**Comment 4: members and the destination.** Changes to workspace members, external keys or OpenTelemetry destinations belong with a credential that has the `org:admin` scope. The destination deserves particular care. Suppose an apply replaces its credentials and the API refuses the key. The destination holds on to the old credentials, and once the observability platform revokes those, exports stop.

**Comment 5: suggested replacements.** An Admin API key was proposed as an alternative. Workspaces, members, external keys, destinations and the organization user data sources do accept one, but changing members, external keys or destinations still calls for an `org:admin` token. A workspace-scoped Developer API key is accepted for none of these resources. A federation rule with `org:admin`, or a login with `--scope org:admin`, works for the entire group.